The org-level agent, the single agent that every organization has for @Claude, is the place to add a skill or plugin that should be available everywhere. An identity profile bound at org scope works as an alternative location. The `config-guide` skill of Anthropic's claude-tag-troubleshoot plugin notes that children, meaning the workspace and channel agent scopes bound to Slack surfaces, inherit the addition automatically.